**The `<instructions>` tag pair in a Claude prompt**

`<instructions>` and `</instructions>` are a pair of XML tags, meaning angle-bracket labels, that can wrap the instructions in a prompt on Claude Platform. Giving the instructions their own pair sets them apart from the documents that Claude should read, each of which gets separate tags.

```text
<instructions>
Summarize the new text of our returns policy in two sentences
for the help center. The old text is there for background.
</instructions>
```

The name is one that a developer chose, since no official list of tag names exists.